**Turning a description into a spreadsheet visualization**

Which job level has the most employees, and where are those people concentrated? A user with headcount data can get at this by describing the visualization needed, for instance a pivot table of headcount by department and level together with a stacked bar chart. Both get built from the workbook's data, and observations about notable patterns come along with them. The feature belongs to Claude for Excel, the spreadsheet sidebar that every paid plan includes.